**Updating allowed IP addresses programmatically**

When an office network changes, an administrator may prefer that automation fetch the organization's allowed addresses and write back a new list. That became possible on December 9, 2026, whether the organization lives in the Claude Console or is a Claude Enterprise organization on claude.ai. The write operation is a replacement of the list. The capability was released as a beta, with a beta header and limits, under the Admin API's IP allowlist management.